Before a post drawn from someone's personal calendar, email or documents shows up where invited people can read it, that person gets to preview it. Claude also requests permission to use those sources and reaches them acting as that person. This behavior applies when Claude Tag runs routines, such as meeting prep or a weekly recap, in a channel of the user's own instead of a direct message.